Before drafting findings in a retaliation matter at a nonprofit, an attorney wants two views: every place where the stories clash, and the best evidence on each allegation. The internal-investigation skill in the employment-legal plugin of Anthropic's claude-for-legal repository defines a query type for each.

Asking "where do accounts conflict" is a conflict query. Claude is told to surface all `contradicts_entry` links, the log field tying an entry to one it conflicts with, and to state for each the conflict, the entries in tension, and any documentary evidence that bears on it. Asking "what's the strongest evidence on each issue" is a strength query. For every issue in the log, Claude identifies the highest-significance entries, any documentary corroboration, and any unresolved conflicts, and presents the result issue by issue.